**`session.status_idle` is optional after a duplicate answer**

`session.status_idle`, the idle event of a session in self-hosted Claude Managed Agents, stopped being dependable in one case with version 0.20.0. If a client approves, denies or sends a result for a tool call that is already closed, the event might not follow. Clients that answer tool calls should be changed so that they don't wait for it after such a repeated answer.